`/hiring-review` is a skill in the employment-legal plugin of Anthropic's claude-for-legal GitHub repository, and its instructions set limits on what it does. It reviews an offer letter, but drafting the letter is outside its job. Likewise, it checks the paperwork for a hire and does not make the decision about whether to hire the candidate. Both limits appear in its list titled "What this skill does not do."